**Where are token counts for each model request in Claude Managed Agents?**

*Session totals are too coarse. I want per-request tokens, including cache activity.*

Read the `span.model_request_end` event. Its `model_usage` field is meant for cost tracking and efficiency analysis, and it holds four counts: `cache_creation_input_tokens`, `cache_read_input_tokens`, `input_tokens` and `output_tokens`.

```json
{
  "type": "span.model_request_end",
  "id": "sevt_456",
  "is_error": false,
  "model_request_start_id": "sevt_123",
  "model_usage": {
    "cache_creation_input_tokens": 0,
    "cache_read_input_tokens": 6656,
    "input_tokens": 3571,
    "output_tokens": 727
  },
  "processed_at": "2026-04-07T04:11:32.189Z"
}
```

Alongside the token counts, this Managed Agents event carries `is_error`, `model_request_start_id` and a `processed_at` timestamp. In the example, the request read 6656 input tokens from the cache, created no cached tokens, produced 727 output tokens and ended without an error.